The `name` body parameter of the Claude API's beta Update API Key endpoint sets the name of an API key. It is an optional string, or null, with a minimum length of 1 and a maximum length of 500 characters. It is sent in the JSON body of `POST /v1/organizations/api_keys/{api_key_id}`:

```bash
curl https://api.anthropic.com/v1/organizations/api_keys/$API_KEY_ID \
    -H 'Content-Type: application/json' \
    -H 'anthropic-version: 2026-10-21' \
    -H "Authorization: Bearer $ANTHROPIC_API_KEY" \
    -d '{"name": "Developer Key"}'
```